Anthropic is involved in running two of the four tool categories that Inference hooks report to a Claude Enterprise organization's AI security server: tools the Claude API runs during the request (`"platform"`) and tools Anthropic runs within the requesting application (`"application"`). Connector and MCP server tools on servers Anthropic knows of, not necessarily vetted, are `"third_party"`. Remaining tools, mostly run by the calling application, are `"client"`. More categories might appear; answer those with a verdict instead of an error, expecting no companion fields. The category is `tool_info.type`.